A team lead, Gabriel, signs off on an MCP server for expense lookups after all its tools pass in the MCP Inspector with default settings. A colleague asks whether that test matches how Claude Code will connect. Gabriel assumed the two always speak MCP identically.

They don't always. MCP has versions, each named by a date. Recent releases of Claude Code ask each MCP server for the 2026-07-28 version and use it if the server supports it. The MCP Inspector, by default, uses the version before that one, 2025-11-25. So Gabriel's default run may have exercised a different protocol version from the one his users' Claude Code will use.

To take Claude's place fully, his team tests again with `--protocol-era modern` added to the Inspector command, which selects the 2026-07-28 version.